**IP address blocking as an opt-out from Anthropic's bots**

IP address blocking is not a dependable way to opt out of crawling by Anthropic's bots (ClaudeBot, Claude-User and Claude-SearchBot). Blocking the addresses from which the bots operate impedes Anthropic's ability to read the site's robots.txt file. For that reason, alternate methods of this kind may not work correctly or persistently guarantee an opt-out. Opting out requires modifying the robots.txt file.